**Q: A tutorial I bookmarked says to turn on reasoning with `thinking: {"type": "enabled"}`. Is that still the right setting for Claude 4.7 and newer models?**

No. That value requests extended thinking, and Claude 4.7 and later models don't support it. The Claude API answers such a request with a 400 `invalid_request_error`:

```text
"thinking.type.enabled" is not supported for this model. Use "thinking.type.adaptive" and "output_config.effort" to control thinking behavior.
```

The replacement on these models is adaptive thinking. Change the type in your Messages API request:

```json
{ "thinking": { "type": "adaptive" } }
```

As the error text says, the effort setting, `output_config.effort`, is the other control you use alongside adaptive thinking to shape how the model thinks.